Two people in the same Slack channel who tag Claude for shared work get the same reach into connected tools, whoever they are. The reason is that Claude Tag draws on the channel's connections, which use its own service accounts, not the access of the person asking. One thing can differ between members: with their approval, a member's own connectors may additionally be used for a task that is theirs.